**Q: We've been running the Linear × Claude Managed Agents bridge and now want something to persist from one session to the next. What does the quickstart offer?**

Cross-session persistence comes from the memory store extension in `managed-agents/linear` of anthropics/claude-quickstarts. Start by adding a file named `memory_stores/<name>.yaml`. Apply it with the `ant` CLI's `ant apply` command, which creates the store and records it in `claude-lock.json`. Then attach the store when the bridge creates a session, by passing a `resources` entry on `sessions.create` with the store's ID taken from `claude-lock.json`:

```
resources: [{type: "memory_store", ...}]
```

The remaining fields, shown as `...`, should be pulled from the `/claude-api` skill's `shared/managed-agents-*.md` docs.